The Salesforce in Claude plugin includes two connectors, one for Salesforce and one for Slack. With both in the bundle, the plugin works without connecting each service separately. An admin still has to configure the Salesforce connector for the organization, and each member signs in to Salesforce on first use. The plugin is in beta on all paid Claude plans for organizations that Salesforce approves through its beta sign-up.